**We use several workspaces. Does `/claude-api managed-agents-secure` just find my agent, or does it matter how my machine is configured?**

Configuration matters. The subcommand, part of the `claude-api` skill that ships with Claude Code, reads your Claude Managed Agents (beta) agent by way of the `ant` CLI. That command-line tool has to be set up for the workspace that the agent belongs to before you start the check. With several workspaces, confirm which one holds the agent you want audited and set up `ant` for that one, following the CLI quickstart.

A current Claude Code is required too, and `claude update` gets you there. Then run the subcommand with the agent's ID after it, or let the skill ask you for the ID.